Field technicians for a solar installer like their troubleshooting assistant, except on the odd job where it keeps them standing on a roof far longer than usual. The developer's first plan was to shorten every reply, on the theory that a faster typical answer would cure those jobs too.

In a Claude API application, the typical wait and the slow tail (the small share of tasks that take much longer) respond to different levers. A change that improves the usual case may leave the outliers alone. When the complaint is about outliers, the first job is to find out why the slow tasks are slow. The developer can roll up per-call timestamps and `usage` objects per task, pull out the slowest ones, and read the agent loop for what those tasks did. Both steps are unbilled, and lever selection comes afterward.